**I've heard some Enterprise security setups can't use Claude's smart reports. Is that true, and which ones?**

That was true as of Anthropic's beta announcement on September 10, 2026. Smart reports, which show admins the work getting done with Claude, its cost and session friction, weren't available with customer-managed encryption keys, HIPAA configurations, or Access Transparency. A fourth restriction was narrower: in organizations with zero data retention, smart reports weren't available for Claude Code, one of the three products a report can include alongside chat and Cowork. Anthropic's wording was that the reports "aren't currently available" in these cases, which describes the state of the beta on that date.